A landscape design studio needs two different things from its proposal tool. The first is ordinary: client-ready documents and a spreadsheet of material costs. The second is peculiar to the studio, which groups plants, spacing and seasonal care notes by rules its founder developed over twenty years.

On Claude Platform, Agent Skills address both needs, in two forms. Pre-built Agent Skills come from Anthropic and give Claude specialized expertise for jobs like creating documents, analyzing data, and processing files. In the API these are `pptx`, `xlsx`, `docx`, and `pdf`, so `docx` and `xlsx` handle the ordinary half.

The planting rules are domain-specific expertise, which is what custom Skills are for. The developer can build one, working from the examples in the Agent Skills Cookbook at https://platform.claude.com/cookbook/skills-notebooks-01-skills-introduction.